"Files only" is the data-access setting in a request to the clinical-trial-forecast skill, written as `Data access allowed: files only`. It is an instruction to the agents, and so is the rule that the user's question and background stay away from the steps that search the web. Nothing enforces either one. To be sure, the skill's README in anthropics/life-sciences says to turn off research connectors in Claude Science under Settings > Connectors, and to leave BACKGROUND, the request's optional confidential field, as none if it is sensitive.